Priya maintains a small library and keeps a sticky note by her monitor listing which commands her coding assistant may run freely, which it must check first, and which it should never touch. Claude Code can enforce that list for her through permission rules. A permission rule targets a specific Claude Code action and does one of three things: it pre-approves the action, denies it, or requires her approval before it runs. She can view and manage these rules with the `/permissions` command.

Her list will not cover everything, and an action that matches none of her rules is not automatically blocked. Such an action can still run, depending on settings such as the session's permission mode, which controls how Claude Code approves tool calls. Anything Priya wants stopped outright should therefore get its own deny rule.